**Worked example: reading the "Weekly field digest" deployment in Claude Managed Agents**

A deployment in Claude Managed Agents is the YAML file that says which agent runs, when, with what opening message and under what spending limit. This one comes from the Field monitor quickstart:

```yaml
name: Weekly field digest
agent: "./agent.md"
environment_id: "./environment.yaml"
vault_ids: []
initial_events:
  - type: user.message
    content:
      - type: text
        text: |-
          Run your scan for the past 7 days and write this week's digest.
schedule:
  type: cron
  expression: "0 9 * * 1"
  timezone: America/Los_Angeles
budget:
  type: limit
  max_list_cost:
    currency: USD
    amount: "500"
```

*Which agent runs?* The one defined in `./agent.md`. Both `agent` and `environment_id` hold relative file paths here, so `environment_id` points to `./environment.yaml` despite the `_id` in its name.

*What is it told to do?* `initial_events` is a list, and its single event has type `user.message`. The event's `content` is another list, holding one `text` block that asks for a scan of the past 7 days and this week's digest.

*When does it run?* The `schedule` block has type `cron`. The expression `"0 9 * * 1"` means minute 0 of hour 9 on Mondays, interpreted in the `America/Los_Angeles` timezone.

*How much can it spend?* The `budget` block has type `limit`, and `max_list_cost` gives a currency and an amount. The amount is a quoted string counted in cents, so `"500"` in USD is $5.

The two remaining top-level fields are `name`, set to "Weekly field digest", and `vault_ids`, which is an empty list.